**Briefing: storing, naming and maintaining hookify rule files**

The hookify plugin in anthropics/claude-plugins-official keeps each rule, a pattern plus the message shown to Claude when it matches, in its own markdown file. The plugin's writing-hookify-rules skill sets these conventions.

**Location.** All rules go in the `.claude/` directory, and each file follows the form `.claude/hookify.{descriptive-name}.local.md`. The skill tells authors to put this line in `.gitignore`:

```
.claude/*.local.md
```

**Names.** A name needs the `hookify` prefix, a descriptive middle part and the `.local.md` ending. The skill's good examples are `hookify.dangerous-rm.local.md`, `hookify.console-log.local.md`, `hookify.require-tests.local.md` and `hookify.sensitive-files.local.md`. It rejects three others, each for a different reason:

- `hookify.rule1.local.md` is not descriptive.
- `hookify.md` lacks `.local`.
- `danger.local.md` lacks the hookify prefix.

**Changes.** Refining a rule means editing its `.local.md` file to adjust the pattern or message, then testing straight away, because the change applies on the next tool use.

**Switching off.** Setting `enabled: false` in the frontmatter disables a rule temporarily while leaving it on disk. Deleting the `.local.md` file disables it for good.

**Reference rules.** Complete samples ship with the plugin under `${CLAUDE_PLUGIN_ROOT}/examples/`. One, `dangerous-rm.local.md`, blocks dangerous rm commands. The other two warn: `console-log-warning.local.md` about console.log and `sensitive-files-warning.local.md` about editing .env files.